Kofi administers Claude Enterprise for a publishing house. He would like editors to keep using a particular model, but he wants to limit how high they can set its effort. He is unsure whether a limit like that can differ from one model to the next.

An example appears in the Claude changelog entry of July 1, 2026 on model entitlements, the beta feature that lets Enterprise admins control which models and effort levels users can access. Its illustration shows a role's model access table. In that table, Opus 4.8 is capped at Medium effort, while the effort menu for Sonnet 5 is open on High. The picture is an example for one role, with effort handled on each model's own entry. Kofi can set his editors' access from the model settings page in Admin settings.